The marketing campaign is over, and the operations lead at an online furniture shop wants to retire the agent deployment that supported it. She asks the engineer on her team which request puts it away, and he first searches for a `DELETE` call.

The beta Deployments API in the Claude API handles this with an Archive Deployment endpoint. It is a `POST` request to the deployment's own path with `/archive` added at the end:

```
POST /v1/deployments/{deployment_id}/archive
```

The engineer replaces `{deployment_id}` with the ID of the campaign's deployment and sends the request. Archiving follows the same pattern as the API's other actions on one deployment, such as `/pause`, `/unpause` and `/run`: each is a `POST` to a sub-path under the deployment's ID.